**Web search as a source of a second code environment**

Web search on the Claude API, like web fetch, enables code execution automatically. For an application that already provides a client-side shell tool, this produces two execution environments even though the developer never added the code execution tool: Anthropic's sandboxed container and the developer's own shell. System prompt instructions that distinguish the two are especially important in this combination.